An application can keep its current executor model and replace only the model that advises it. With the beta advisor tool on Claude Platform, no executor rejects Claude Fable 5.2 in the advising role. Before switching, check whether any code reads the text of the advice, because Claude Fable 5.2 returns advice in encrypted form when it acts as advisor. The change itself is one field in the advisor tool definition:

```json
{"model": "claude-fable-5-2"}
```